**Lab Notebook: Rerunning an Older Model Evaluation on the Claude API**

The aim is to repeat a long-document question-answering comparison that a colleague ran on several Claude 4-series models. All calls go through the Claude API, whose lifecycle dates also apply to Claude Platform on AWS, Anthropic-managed Google Cloud and Microsoft Foundry. Amazon Bedrock and Google-managed Google Cloud follow their own schedules.

**Rows that cannot be reproduced.** Three baselines are retired. Claude Opus 4 (`claude-opus-4-20250514`) and Claude Sonnet 4 (`claude-sonnet-4-20250514`) both ended on Jun 15, 2026, and Claude Opus 4.1 (`claude-opus-4-1-20250805`) ended on Aug 5, 2026. Their old scores stay in the report as historical figures.

**A row with a deadline.** Claude Opus 4.5 is deprecated and retires on Jan 22, 2027. Its runs go first in the queue. The config lists the full ID `claude-opus-4-5-20251101`, and the alias is `claude-opus-4-5`.

**A row that can run.** Claude Sonnet 4.6 is a previous-generation Sonnet. It supports adaptive thinking, which is the recommended mode for it, so the rerun uses that setting.

**A new row.** Claude Haiku 5.5 joins the comparison. It matches Claude Sonnet 4.6 on capacity, since both have a 1M context window and a maximum output of 128K tokens. Token counts need care: the newer tokenizer in Claude Haiku 5.5 turns the same text into about 30% more tokens, so the "tokens used" column is not directly comparable with figures from an older tokenizer.

Limits are confirmed live with the Models API in the Python SDK:

```python
m = client.models.retrieve("claude-opus-4-5")
m.max_input_tokens   # context window (int)
m.max_tokens         # max output tokens (int)
```